`strictKnownMarketplaces` and the other Claude Code settings that restrict which plugins users can install also apply to mods. A mod is a plugin that runs code inside Claude Code, so these settings decide whether it can be installed at all. Their effect stops there. With install restrictions alone, fewer mods load, but any mod that is still permitted keeps making network requests through `$.http.fetch`.